An organization that wants Claude Desktop to run in third-party inference mode installs the standard desktop app and delivers a managed configuration that turns the mode on. Testing can begin on one machine. The full rollout then moves from checking devices to picking a configuration delivery method, installing the app and verifying the result. This pairing of standard app and managed configuration is called Claude Desktop on third-party, abbreviated as Claude Desktop on 3P.